**`uv lock`, `poetry lock`, `pip-compile`, `pipenv lock` in the 1.x upgrade**

`uv lock`, `poetry lock`, `pip-compile` and `pipenv lock` each regenerate a Python project's lockfile, the file recording resolved dependency versions. One of them is run after the requirement for the `anthropic` Python SDK has been rewritten from 0.x to 1.x. The command to pick is the one belonging to the tool the project already uses. In a uv project, for instance:

```
uv lock
```